Hannah runs an online bookshop on Shopify and wants to group a dozen titles together as a summer reading selection. She also has an older grouping that needs revising, though she can't recall exactly what she named it.

The Shopify plugin for Claude has five tools for collections, which is the term its tool names use for such groupings. Its Claude marketplace listing names them as `search_collections`, `get-collection`, `create-collection`, `update-collection` and `add-to-collection`.

Judging by those names, Hannah's summer selection corresponds to `create-collection`, with `add-to-collection` for putting titles into it. The half-remembered older grouping corresponds to `search_collections` and `get-collection`, and her revisions to `update-collection`. Only the search tool is written with an underscore; the other four collection tools are hyphenated.